**Q: STEP import in rfq-to-quote. Reliable? Does it modify the customer's geometry?**

Path C1 of `rfq-to-quote`, in the Claude for Manufacturing plugin, is unverified: it has never been run through the Fusion connector. It imports the customer's STEP file as bodies into a new document, named like any estimating model, and the file has to be on the machine running Fusion.

The geometry is not modified. Nothing is generated on this path, which means no sketch, no extrude and no change to the imported bodies. The import is only read, through a read-only operation that returns the bounding box, the volume, and the planar and cylindrical faces with their sizes.